**How to Choose Colors and a Motif with the pptx Skill**

The pptx skill in the anthropics/skills repository gives Claude four design choices to settle before starting on slides.

1. **Pick a palette for the topic.** It should be bold and informed by the content, and generic blue should not be the default. To test it, imagine the colors in a completely different presentation. If they would still "work" there, the choices aren't specific enough.
2. **Let one color dominate.** Give it 60-70% of the visual weight, add 1-2 supporting tones and one sharp accent, and never weight all colors equally.
3. **Set the dark/light contrast.** The "sandwich" structure puts dark backgrounds on the title and conclusion slides and light ones on content. Dark throughout is the alternative, for a premium feel.
4. **Commit to one visual motif.** A motif is a distinctive repeated element, such as rounded image frames or icons in colored circles, carried across every slide. A color bar or accent stripe must not serve as the motif.

The skill offers ten palettes as inspiration:

| Theme | Primary | Secondary | Accent |
|---|---|---|---|
| Midnight Executive | `1E2761` navy | `CADCFC` ice blue | `FFFFFF` white |
| Forest & Moss | `2C5F2D` forest | `97BC62` moss | `F5F5F5` cream |
| Coral Energy | `F96167` coral | `F9E795` gold | `2F3C7E` navy |
| Warm Terracotta | `B85042` terracotta | `E7E8D1` sand | `A7BEAE` sage |
| Ocean Gradient | `065A82` deep blue | `1C7293` teal | `21295C` midnight |
| Charcoal Minimal | `36454F` charcoal | `F2F2F2` off-white | `212121` black |
| Teal Trust | `028090` teal | `00A896` seafoam | `02C39A` mint |
| Berry & Cream | `6D2E46` berry | `A26769` dusty rose | `ECE2D0` cream |
| Sage Calm | `84B59F` sage | `69A297` eucalyptus | `50808E` slate |
| Cherry Bold | `990011` cherry | `FCF6F5` off-white | `2F3C7E` navy |